The first text line of a message delivered to a remote session is written for people reading the transcript, so software should not use it for attribution. Anthropic's Compliance API provides server-recorded values, never drawn from message text, in the `delivery` field. It is set on messages arriving outside the session's own turns, except in some cases of unreadable content, as a PollEvent, SessionNotice, QueuedNotification or Unknown object. Where one entry bundles several events, each with its own text block, the first event naming a sender is described. New types may appear, and an unfamiliar `type` counts as `unknown`.